**Multi-install MCP tunnels: the two cases they fit**

A multi-install MCP tunnel in Claude Enterprise is one tunnel whose tunnel stack is deployed on more than one cluster or host. It suits two situations. The first is continuity: you want the tunnel to go on serving when one cluster or host stops. The second is relocation: you move the tunnel by adding an install in the new location and afterwards removing the old install.